# Exercise: repair this CreateSession body

A developer using Claude Managed Agents (beta header `managed-agents-2026-04-01`) wants a session that starts work at once and spends no more than $25.00. Find three mistakes.

```json
{
  "agent": "agent_abc123",
  "system": "You review code.",
  "budget": {
    "type": "limit",
    "max_list_cost": { "amount": "25", "currency": "USD" }
  },
  "initial_events": [
    { "type": "user.message", "content": [{ "type": "text", "text": "Review the auth module." }] }
  ]
}
```

## Solution

1. **`system` is in the wrong request.** The agent is created first, and `system`, `model`, `tools`, `mcp_servers` and `skills` are top-level fields of CreateAgent. A session can replace them for itself only through the `{type: "agent_with_overrides", id, version?, ...}` form of `agent`.
2. **`environment_id` is absent.** It is required along with `agent`.
3. **The budget is 25 cents.** `amount` is a string in cents, so $25.00 is `"2500"`.

The repaired body also uses three more optional fields, `async_tools`, `title` and `metadata`:

```json
{
  "agent": "agent_abc123",
  "environment_id": "env_abc123",
  "async_tools": { "type": "enabled" },
  "title": "Auth module review",
  "budget": {
    "type": "limit",
    "max_list_cost": { "amount": "2500", "currency": "USD" }
  },
  "initial_events": [
    { "type": "user.message", "content": [{ "type": "text", "text": "Review the auth module." }] }
  ],
  "metadata": { "key": "value" }
}
```

The optional `resources` and `vault_ids` fields are unused here. Keep `budget` in the creation request, since a later update can change or remove a budget but cannot add one.